**Which files go in which variant directory? Checklist please. Using the eval report builder from the claude-api skill.**

The files fall into three groups, depending on whether the variant is the `baseline` or a later `v<N>`:

- **Every variant:** `results.jsonl` holds per-case scores, perf and tags, and `traces/<id>_rep<k>.json` holds the per-case transcripts.
- **Non-baseline variants only:** `change.md` explains what changed and why, `change.patch` is the unified diff of the edited harness files, and each edited file gets a snapshot pair named `<name>.before.<ext>` and `<name>.<ext>`.
- **Optional:** `summary.json` carries `description`, `label`, `target` and `suspicious`.

Check the second group carefully. Leaving those files out raises no error, and the report is produced with an empty Harness Changes panel.